The holder of a revoked connect token keeps a limited ability on a Claude Enterprise MCP tunnel for as long as the token's open connections last. During that period, the holder can take requests meant for your MCP servers, and those requests can fail. Reading them isn't possible with only the token. The period ends within about 5 minutes, or within 1 hour during an outage of Anthropic's token check.